**What's this `wrun_` id, and who picks the run's name? I never set one.**

`wrun_` is the prefix for dynamic workflow run IDs in Claude Managed Agents (beta). A workflow run is a job that the session's agent starts, and its id reaches you as `workflow_run_id` on the `workflow_run.created` event. The later status and phase events use that same id, so store it as the run's key.

The `name` on that event is either written by the model or assigned by the server, which is why you see one without having set it. There is also a `description`, which is `null` when the workflow gives none, so handle the empty case before displaying it. The event lists the workflow's declared `phases` as well.